**Reading a streaming call line by line: Claude API, Go SDK**

Streaming delivers a reply as a sequence of events, so a program can handle text as it arrives. The program fragment below asks `claude-opus-5-6` for a haiku, with `client` standing for the SDK client.

```go
stream := client.Messages.NewStreaming(context.Background(), anthropic.MessageNewParams{
    Model:     "claude-opus-5-6",
    MaxTokens: 64000,
    Messages: []anthropic.MessageParam{
        anthropic.NewUserMessage(anthropic.NewTextBlock("Write a haiku")),
    },
})
defer stream.Close()

for stream.Next() {
    event := stream.Current()
    switch eventVariant := event.AsAny().(type) {
    case anthropic.ContentBlockDeltaEvent:
        switch deltaVariant := eventVariant.Delta.AsAny().(type) {
        case anthropic.TextDelta:
            fmt.Print(deltaVariant.Text)
        }
    }
}
if err := stream.Err(); err != nil {
    log.Fatal(err)
}
```

**`stream := ...`** Only one variable stands on the left, because `NewStreaming` returns the stream and nothing else. Its inputs are a context and an `anthropic.MessageNewParams`.

**The request literal.** Three fields make up this minimal body. `Model` is written as an ordinary string, `MaxTokens` is 64000, and `Messages` holds one user turn that wraps a text block.

**`defer stream.Close()`** The close is scheduled immediately after the stream is created.

**`for stream.Next()`** This method serves as the loop condition, and `stream.Current()` hands over the event for the current pass.

**The outer switch.** `AsAny()` gives a type switch a value whose concrete type it can match. The case selects `anthropic.ContentBlockDeltaEvent`.

**The inner switch.** A second `AsAny()`, this time on the event's `Delta`, narrows the value to `anthropic.TextDelta`. The piece of text sits in its `Text` field.

**`stream.Err()`** The opening call gave back no error value, so failure is detected here, once iteration has stopped.